Hannah, a QA lead, selects a saved conversation on her test server without any complaint from the app. The refusal arrives only when she sends her first message, and she wonders why a file that was just offered to her is now rejected.

In a Claude Desktop SSH remote session resumed with `/resume`, the app checks the session's files again at the first message. It refuses a file that records a deferred tool call, which the error describes as a command that would run by itself. The details read:

```text
Claude Code wasn't started, because this session's file on the host couldn't be checked, can be changed by another user, or holds a command that would run by itself.
```

The text names three possible causes, so Hannah also checks that the file exists under `~/.claude/projects` on the host and looks at its owner and mode.